**Decision guide: `/v1/tunnels` or the Admin API for MCP tunnel token rotation**

The Claude Admin API endpoint `POST /v1/organizations/tunnels/{tunnel_id}/rotate_token` issues a fresh token for an MCP tunnel and makes the current token invalid for new connections. It is deprecated. `/v1/tunnels` on the Claude API supersedes it, and the Admin API endpoint will be removed after a migration window. The right choice depends on whether the integration exists yet.

**If you are starting a new integration,** build on `/v1/tunnels`. Send the `anthropic-beta: mcp-tunnels-2026-06-22` header, and authenticate with a WIF token that carries the `workspace:manage_tunnels` scope.

**If you already call the Admin API endpoint,** your integration keeps working during the migration window with the `anthropic-beta: mcp-tunnels-2026-05-19` header and the `org:manage_tunnels` scope. That support is temporary, so the code has to move to `/v1/tunnels` before the endpoint is removed.

| | New integration | Existing integration |
|---|---|---|
| API | Claude API | Admin API |
| Path | `/v1/tunnels` | `/v1/organizations/tunnels/{tunnel_id}/rotate_token` |
| `anthropic-beta` value | `mcp-tunnels-2026-06-22` | `mcp-tunnels-2026-05-19` |
| Scope | `workspace:manage_tunnels` | `org:manage_tunnels` |
| Status | The replacement | Deprecated, works during the migration window |

A migration changes more than the URL. The beta header moves from the `2026-05-19` value to the `2026-06-22` value, and the credential becomes a WIF token whose scope starts with `workspace:` in place of `org:`. Check the path, the header and the scope together when planning the move.